**When avoiding Auto mode still triggers the review**

Requests for the provider's Auto mode review aren't limited to Auto mode in Claude Desktop on third-party (3P). One case is the Claude tab from version 19.28495.1 onward. Another is any new session where Claude can act in a browser or the preview pane, once the built-in safety check has ended. In both, a session in **Manual** mode asks for the review. So if an LLM gateway or its provider rejects review requests, having users start new sessions in **Manual** mode stops the failures only some of the time.